The owner of an online shop hates that customers keep hitting a broken checkout while the fix waits for a reviewer. He asks his developer whether the broken feature could be switched off in the meantime. The Sentry autofix quickstart in anthropics/claude-quickstarts describes an extension for this: give the Claude Managed Agents agent a second custom tool that asks to turn off a LaunchDarkly flag for the broken code path while the pull request waits for review.

It comes with three requirements. The tool stays host-side like `open_pull_request`, meaning the quickstart's server acts on the request. The flag key is fixed in config. The host also waits for a person to approve, for example through a Slack button or a CLI prompt, before it calls LaunchDarkly.